**Do I come out of the Claude Academy scientists' course with anything I can keep using, or is it all theory?**

You build working things along the way. In AI Fluency for Scientists, a beta course on Claude Academy, learners create three of them. One is a workspace where Claude already knows your research, so you stop explaining it. Another is an agent that finds the new papers in your field and reports to you every week. The last is a benchmark made of five tasks, which shows you whether a new model is better at your own work.